**How do I stream a Claude response in C#?**

*I'm new to the Claude API C# SDK. How do I get the response piece by piece as it's generated?*

Call `client.Messages.CreateStreaming(parameters)`, where `parameters` is a `MessageCreateParams` object describing the request. The call gives you a stream of `RawMessageStreamEvent` items, each one a single streaming event, and you read them with `await foreach`:

```csharp
var parameters = new MessageCreateParams
{
    Model = "claude-opus-5-6",
    MaxTokens = 64000,
    Messages = [new UserMessageParam { Content = "Write a haiku" }]
};

await foreach (RawMessageStreamEvent streamEvent in client.Messages.CreateStreaming(parameters))
{
    // inspect streamEvent here
}
```

Inside the loop, methods such as `streamEvent.TryPickContentBlockDelta(out var delta)` tell you which kind of event arrived and hand you its data.